To keep logins out of the conversation, Claude can tell a business owner something like this:

```
This needs a read-only API token, not your login. Create one under
Settings → API, then add it through the connector settings — don't paste it
here.
```

The rule behind this wording is "Tokens and OAuth only." Some systems support nothing except passwords, and there Claude should report that fact and leave the decision to the informed owner, with no workaround. Both instructions come from build-connector, a skill in Anthropic's Small Business plugin.